**Tool reference: the Nimble connector for Claude**

Nimble is a web search and extraction connector in the Claude marketplace. It provides 18 tools, which are the named operations that the connector makes available. Sorted by name, they fall into a group of five, a group of four and a group of nine.

**Five tools cover search, extraction, mapping and task results.**

```
nimble_search
nimble_extract
nimble_extract_async
nimble_map
nimble_task_results
```

**Four tools relate to crawling.**

```
nimble_crawl_run
nimble_crawl_status
nimble_crawl_list
nimble_crawl_terminate
```

**Nine tools relate to agents.**

```
nimble_agents_list
nimble_agents_get
nimble_agents_run
nimble_agent_run_async
nimble_agents_status
nimble_agents_generate
nimble_agents_publish
nimble_agents_update_from_agent
nimble_agents_update_session
```

The names line up with the four capabilities in Nimble's marketplace listing, which says that the product connects AI agents to the live web with vertically-tuned search, extraction, mapping and crawling. Search and mapping each have one tool that carries the capability's name, `nimble_search` and `nimble_map`. Extraction has two, `nimble_extract` and `nimble_extract_async`. Crawling has four, and all of them begin with `nimble_crawl_`.

One spelling is easy to get wrong. Eight of the nine agent tools begin with the plural prefix `nimble_agents_`, but `nimble_agent_run_async` uses the singular word "agent". It is one of two tools whose names end in `_async`, the other being `nimble_extract_async`.

The agent group is the largest and accounts for half of the total: five plus four plus nine gives the full count of 18.